`JsonOutputFormat.Schema` in the Claude C# SDK is a `Dictionary<string, JsonElement>` whose keys are JSON Schema keywords. It describes the raw schema for structured outputs, the feature that makes Claude's response follow a JSON schema. An anonymous object serves for `"properties"` and a string array for `"required"`, each converted with `JsonSerializer.SerializeToElement`.

```csharp
Schema = new Dictionary<string, JsonElement>
{
    ["type"] = JsonSerializer.SerializeToElement("object"),
    ["properties"] = JsonSerializer.SerializeToElement(new
    {
        name = new { type = "string" },
        demo_requested = new { type = "boolean" },
    }),
    ["required"] = JsonSerializer.SerializeToElement(
        new[] { "name", "demo_requested" }),
    ["additionalProperties"] = JsonSerializer.SerializeToElement(false),
},
```